Grace trains new primary teachers and has a free afternoon to practice building course content with AI. She isn't sure what to make first or in what order to work.

The exercise in Lesson 4 of Claude Academy's AI Fluency for Educators course gives her a menu. It asks educators to create one or more of four materials: a lecture slide deck, a study/revision guide, an interactive in-class exercise, or a knowledge check quiz. Grace can pick a single option or several. All four follow the same three stages. In "setting up the task," she gives the AI the relevant background. In "creating and refining," she develops the material with the AI. In the "final check," she reviews the result, for example by verifying factual accuracy on slides or confirming that quiz answers are correct.